**Questions and Answers: Keeping Track of a Mailbox with LZ Virtual Mail**

*What is LZ Virtual Mail?*
It is the Claude Marketplace listing for LegalZoom Virtual Mail, which turns business and personal postal mail into digital form. Through the listing, that mail can be found, understood and managed in Claude.

*Can a user see the overall state of the mailbox?*
Yes. Mailbox status and alerts can be reviewed from Claude. The listed tools for account and mailbox information include `get_inbox_overview`, `list_inboxes`, `list_recipients` and `get_current_user`.

*How is digitized mail organized?*
Folders and tags are the two means of organization. The tool list includes `list_folders` and `list_tags` under matching names.

*Is it possible to follow a request after making it?*
Users can check the progress of mail-handling requests in Claude, so a request can be revisited after it has been submitted.

*What about shipments and checks?*
Both can be followed. LZ Virtual Mail supports tracking shipments and available check-forwarding activity. The qualifier "available" applies to check forwarding: what can be tracked is the activity that is available. Two tools relate to these tasks, and both names end in `_by_mail_item`:

```
get_shipment_by_mail_item
get_check_deposit_by_mail_item
```

*Are there tools that are not about mail items, folders or inboxes?*
The list also contains `get_field_reference` and `ping`, which sit alongside the account and mailbox tools as reference and general-purpose entries.